An online bike retailer is planning three agents: one to clean up product listings, one to summarize returns and one to prepare weekly sales sheets. All three need the same kind of workspace for their tools, and the developer has begun writing out the same sandbox setup three times.

Claude Managed Agents makes the repetition unnecessary. The sandbox that an agent runs in is defined by an environment config, and an environment config is reusable across agents. What differs between the three jobs, namely tools, skills, model and system prompt, goes into a separate agent config for each.

The retailer ends up with one environment config and three agent configs. Sharing the config does not mean sharing one container: each run is a session, and Anthropic provisions a sandboxed container per session where that agent's tools execute.